**Q: Is there a free way to make Claude Sonnet 5.5 finish coding jobs at `low` effort? I'm hoping a system prompt does it with no downside.**

A system prompt helps, but it isn't free. Add both paragraphs:

```text
Keep working until everything the user asked for is done, and only stop to ask when you can't go on without the user or before a risky step.

When the work the user asked for is done and checked, stop and report. Don't add features, tests, files, docs, or refactors that weren't asked for. If you think one would help, mention it at the end instead of doing it.
```

With this text, Claude Sonnet 5.5 carries more of the work through at `low` and `medium` effort, which makes those sessions run longer and cost more. It also doesn't replace your own rules about risky or irreversible actions, so leave those rules in the system prompt. If you're able to raise effort, try that first.